Stripping quotes with `sed` and trimming with `head` is how a car-rental firm's developer gets five agent identifiers out of a listing. She feeds them to a follow-up command that spot-checks each agent, and the pipeline is hard for teammates to read.

The `ant` CLI has flags for both jobs. On a list command, `--transform id -r` prints bare IDs, one per line, which composes directly with `xargs`. `--max-items N` bounds how many results come back, so `head` isn't needed:

```sh
ant beta:agents list --transform id -r --max-items 5 \
  | xargs -n1 ant beta:agents retrieve --agent-id
```

List endpoints in `ant` auto-paginate, and `--max-items` is the cap on total results. `--limit` only sets the server page size, so it doesn't replace `--max-items`. The `beta:` prefix on these Claude Managed Agents commands sets the right `anthropic-beta` header automatically.